**I thought Claude Code always revives crashed background sessions, but I killed one and it stayed dead. Why?**

Restarting isn't unconditional. The supervisor, the background service hosting these sessions, can restart a process that exits unexpectedly while the supervisor itself is running. There's an explicit exception: a session you backgrounded with `←` or `/background` and then ended with `kill` isn't restarted.

To bring it back yourself, open agent view, select the session's row, and press `Enter`.

```bash
claude agents
```

Agent view is in research preview, so the interface and shortcuts may change.